**Icon search in Claude for PowerPoint**

Icon search lets Claude search Microsoft's icon library from Claude for PowerPoint. It is available only when users sign in with a Claude account and inference goes to `api.anthropic.com`. The add-in sends the search words that Claude writes to `pivot.claude.ai`, which passes them to Microsoft's icon service. Those words can reflect the conversation or the presentation. The request to Microsoft does not include the user's account or email address.